**What unlocks automatic summarization of old turns on the Claude Messages API? I can't tell if it's a setting or something I send.**

You send it with the request. The feature is threshold compaction, which has the API summarize older context partway through an ordinary request once input tokens reach a threshold you set. It is in beta, so a Messages API request needs this beta header:

```text
compact-2026-01-12
```

Beta headers are how you reach experimental features and new model capabilities before they become part of the standard API. Besides sending the header, you opt in by adding a `compact_20260112` edit to `context_management.edits`. The trigger is 150,000 input tokens by default and must be at least 50,000. Only select models support the feature.